`read_timeout_seconds` is passed to the MCP `ClientSession` in a Python worker that wraps an MCP server for a Claude Managed Agents (beta) self-hosted sandbox. The timeout lives on the MCP client, and it converts a hung tool call into an error result, so the failure is faster and clearer. The import of `streamable_http_client` requires `mcp` 1.24 or later.

```python
from datetime import timedelta
from mcp import ClientSession
from mcp.client.streamable_http import streamable_http_client

async with (
    streamable_http_client(MCP_SERVER_URL) as (read, write, _),
    ClientSession(
        read, write, read_timeout_seconds=timedelta(seconds=60)
    ) as mcp_session,
):
    await mcp_session.initialize()
```